A front-end developer named Tomás has written a small JavaScript program that checks code, and he bundles it with his team's Claude Code plugin. He wants one of the plugin's commands to run that program on whatever file a teammate names.

The plugin-dev plugin's command-development skill, in anthropics/claude-plugins-official, calls this the plugin script execution pattern, intended for running Node.js scripts the plugin provides. The command's Markdown uses bash execution, written as an exclamation mark followed by a command in backticks:

```markdown
!`node ${CLAUDE_PLUGIN_ROOT}/scripts/script-name.js $1`
```

`${CLAUDE_PLUGIN_ROOT}` is the environment variable that gives a portable path to the plugin, and `$1` is the first argument passed to the command. Tomás swaps `script-name.js` for his own file name. Because the line runs through bash, the command's frontmatter also has to allow it; the skill's simple example uses `allowed-tools: Bash(node:*), Read`.